**Keeping a way back from a self-hosted Claude Managed Agents upgrade**

To preserve the option of rolling back a self-hosted Claude Managed Agents upgrade, hold on to three things from the release you run now: its archive, its images, and its settings. The new release gets copies of the settings, and the originals stay where they are. This extraction and copying is the preparation step, and on both Kubernetes and Docker Compose it belongs before the maintenance window opens.